**Designing a report generator on the Claude API. How do I decide between one request and a multi-stage pipeline?**

Ask yourself two things. Do you need to inspect the intermediate outputs? Must the work follow a specific pipeline structure? A yes to either points to explicit prompt chaining, which means breaking the task into sequential API calls. For instance, if you want to examine the outline before any report text is written, make the outline its own call.

When neither need applies, chaining usually isn't required. Current Claude models, including Claude 4.6 and later models, handle most multistep reasoning internally through adaptive thinking and subagent orchestration, in which Claude delegates work to specialized subagents when subagent tools are available.